**Finding and repairing a badly shaped permission rule in Claude Code**

To learn whether Claude Code skipped one of your permission rules because of its shape, run `claude doctor` or read the invalid-settings dialog that appears as an interactive session starts. Both list the rule along with the settings file it came from. Edit that file so the rule stops at its closing parenthesis: `Bash(ls) x` becomes `Bash(ls *)`. The entry to look for starts like this:

```text
Invalid permission rule "Bash(ls) x" was skipped: Malformed Tool(content) rule
```